**Q:** A teammate handles the Claude Console; I only have a terminal. How do I make the key, and what do I hand over?

**A:** For customer-managed encryption keys (CMEK) on Claude Platform on AWS, save your key policy as `key-policy.json`. This sample needs the hosting account's ID and the workspace's compartment ID filled in:

```json
{
  "Version": "2012-10-17",
  "Statement": [
    {
      "Sid": "AccountRootAdmin",
      "Effect": "Allow",
      "Principal": {
        "AWS": "arn:aws:iam::<AWS_ACCOUNT_ID>:root"
      },
      "Action": "kms:*",
      "Resource": "*"
    },
    {
      "Sid": "AllowClaudePlatformOnAWSCrypto",
      "Effect": "Allow",
      "Principal": {
        "Service": "aws-external-anthropic.amazonaws.com"
      },
      "Action": ["kms:Encrypt", "kms:Decrypt", "kms:GenerateDataKey"],
      "Resource": "*",
      "Condition": {
        "StringEquals": {
          "kms:EncryptionContext:anthropic:compartment_uuid": ["<COMPARTMENT_UUID>"]
        },
        "ArnLike": {
          "aws:SourceArn": "arn:aws:aws-external-anthropic:*:<AWS_ACCOUNT_ID>:workspace/*"
        }
      }
    },
    {
      "Sid": "AllowClaudePlatformOnAWSDescribe",
      "Effect": "Allow",
      "Principal": {
        "Service": "aws-external-anthropic.amazonaws.com"
      },
      "Action": "kms:DescribeKey",
      "Resource": "*",
      "Condition": {
        "ArnLike": {
          "aws:SourceArn": "arn:aws:aws-external-anthropic:*:<AWS_ACCOUNT_ID>:workspace/*"
        }
      }
    }
  ]
}
```

Then run this AWS CLI command, with `<REGION>` set to the workspace's region:

```bash
aws kms create-key \
  --region <REGION> \
  --description "Anthropic CMEK" \
  --key-usage ENCRYPT_DECRYPT \
  --policy file://key-policy.json
```

Send your teammate the `KeyMetadata.Arn` value from the output. That ARN is what they enter when adding the key in Claude.